A newly launched Claude model may have no typed constant in the installed release of the Anthropic Go SDK, which might list only the previous generation. Choosing from whatever constants exist can therefore lead to an older model. Decide on the model first and pass its string id, for example:

```go
Model: "claude-opus-5-6",
```

The constants that trail launches are the `anthropic.ModelClaude*` family, and the SDK's release notes tell whether a current model has gained one.